**Agent scripts can no longer reach the gateway**

A data engineer has Claude run a shell script that calls the company's model gateway. It worked for months on a third-party (3P) deployment of Claude Desktop, although nobody had ever allowed that host. After an update, the script can't connect.

Claude Desktop v2.37337.1 (2026-10-13) changed which hosts the agent's tools reach automatically. These were no longer added to `coworkEgressAllowedHosts`, the list of allowed outbound hosts:

- the inference provider's hosts
- the gateway's hosts
- the OTLP collector's hosts
- `api.anthropic.com`

An administrator must list any of them that agents' shell commands, web fetches, or http hooks call. For this script, the administrator adds the gateway's host name to `coworkEgressAllowedHosts`, then reviews other scripts and hooks for calls to the remaining hosts.